**Who deletes session data that lands on my self-hosted worker?**

*Our worker for Claude Managed Agents writes tool outputs to its logs. Do Anthropic's retention rules clean those up eventually, or is that on us?*

That's on you. Anthropic cannot enforce data retention inside a self-hosted environment for Claude Managed Agents (beta). From the moment session content arrives at your worker, Anthropic's data lifecycle controls no longer cover it. Conversation content and tool outputs pass through the worker and remain in your environment, and Anthropic can't see what the worker does with them after delivery. Keeping, redacting, or deleting those logs is therefore something you handle under your own policies.